`chartjs-plugin-annotation` is the Chart.js plugin that the S&P Global plugin's earnings-preview-beta report template loads from a CDN (content delivery network). A comment in the template says that the CDN-loaded plugin must be explicitly registered and that it is available as a global after the script tag loads. The first statement of the chart script therefore checks for the global and registers it:

```js
if (window['chartjs-plugin-annotation']) {
  Chart.register(window['chartjs-plugin-annotation']);
}
```